`client.beta.files.upload({ file })` is the SDK method for the Upload operation of the Claude Platform Files API. It corresponds to the HTTP request `POST /v1/files`. In Claude Managed Agents, this is how a developer uploads a file that will be used as a session resource. In TypeScript, with `file` holding the file to send, the call looks like this:

```ts
await client.beta.files.upload({ file });
```